The QuickDesign skill treats voiceover commercials, those in which the model on screen is not speaking, as still needing a narrative arc, meaning a planned open, reveal and close across the segments. In these videos, its narrative-arc reference says, the arc is carried by gaze, posture and props, not by mouth movement. The skill is published in the anthropics/claude-plugins-community GitHub repository.